# Worked example: sharing a Personal Finance chat from Claude

Dana uses Personal Finance in Claude, where Claude can draw on her linked accounts. She has asked about her spending, and Claude has answered with figures from those accounts and made a chart. Now she wants her brother to see the conversation.

**Step 1: She works out what he'll see.** Sharing creates a snapshot of the chat. Because Claude used her linked accounts, the snapshot shows her messages and Claude's responses, and any figures from her accounts are included. The chart can appear too, figures and all, as can any other artifact Claude made.

**Step 2: She picks a method.** Dana isn't on a Team or Enterprise plan, which can't share publicly, so a public link is open to her. A snapshot shared that way can be viewed by anyone with the link. The alternative is to share the chat with specific people, inviting only them by email. She goes with the public link and sends it to her brother.

**Step 3: She finds the chat again later.** Once he has read it, Dana opens Settings > Privacy, scrolls to the Your data section and clicks "Manage" next to Shared chats, which brings up the log of chats she has shared.

**Step 4: She closes access.** In the Shared chats modal, she clicks "Unshare" next to the spending chat. That revokes access to the last snapshot she shared.